**How to orient yourself in the Zoom Video SDK for macOS with the Zoom plugin's reference map**

These steps follow the macOS reference map, a short file of links and focus areas in the video-sdk skill of the partner-built Zoom plugin for Claude. The plugin lives in the anthropics/knowledge-work-plugins repository on GitHub.

**Step 1. Open the map.** Starting from the repository root, the path is:

```
partner-built/zoom-plugin/skills/video-sdk/macos/references/macos-reference-map.md
```

**Step 2. Place your question in a focus area.** The map names four API areas that deserve attention on macOS. A question about a session's context or its lifecycle falls under the first. Work with video, audio or sharing belongs to the second, the video/audio/share helpers. Anything involving delegates or event callbacks goes to the third, which the map calls "Delegate/event callback contracts". The fourth area gathers the chat/command helpers together with the auxiliary helpers.

**Step 3. Pick a documentation anchor.** The map offers exactly two starting links, which it calls docs anchors. For the integration docs of the Zoom Video SDK on macOS, go to:

```
https://developers.zoom.us/docs/video-sdk/macos/
```

To look up a class, use the API class index instead:

```
https://marketplacefront.zoom.us/sdk/custom/macos/annotated.html
```

**Step 4. Combine the area with the anchor.** Suppose a developer has a question about event callbacks in a macOS app built on the Zoom Video SDK. The matching focus area is delegate/event callback contracts, so the developer keeps that area in mind while browsing the class index at marketplacefront.zoom.us, and turns to the developers.zoom.us address for the integration docs. The same two links serve all four focus areas, since the map lists no separate link per area.